**We don't want Claude searching the web. Can our Enterprise org just leave the setting alone so it stays off?**

Leaving it alone would not keep it off. Anthropic announced on December 16, 2026 that web search would turn on January 15, 2027 for existing Claude Enterprise organizations that haven't saved a setting for it. To keep web search off, Anthropic's instruction is to open Organization settings > Capabilities and select Keep disabled before January 15, 2027. The exceptions are organizations with HIPAA or CMEK, and those on K-12 programs, which Anthropic says aren't affected by the change. Web search is the feature that lets Claude search the web and read linked pages.